**What's the overall lifecycle for a Zoom Video SDK app in Unity? I just want the stages in order.**

The Unity Lifecycle Workflow document in the Zoom plugin's Video SDK skill describes eight stages. That plugin sits in the partner-built section of the anthropics/knowledge-work-plugins GitHub repository. The stages run as follows:

1. Get a token from the backend.
2. Initialize the Unity wrapper.
3. Bind SDK events.
4. Join the session.
5. Map state to the Unity scene/UI.
6. Handle media and participant updates.
7. Leave the session.
8. Dispose of the wrapper and resources.

The document draws them as a straight flowchart, with each stage leading to the next and no branches.